**Why did the Claude plugin directory hold my plugin with "Scripts the validator couldn’t follow"? And do the scripts my `SKILL.md` mentions count?**

The validator can follow only plain shell scripts. It holds a file for a reviewer when a hook, an MCP or LSP server command, or a `` !`…` `` line in a skill or command does one of these:

- runs a non-shell file from the plugin
- passes a whole directory to an interpreter
- runs a shell script that itself runs another file

A script that `SKILL.md` merely tells Claude to run is outside this check. To avoid the hold, keep hook or server logic in shell scripts that write each path as `${CLAUDE_PLUGIN_ROOT}/<file>`, where Claude Code sets that variable to the plugin's installation directory.